**Choosing a compaction approach for a tutoring or brainstorming chat**

A tutoring app whose explanations run for dozens of exchanges, a brainstorming tool, or an assistant that revises drafts on user feedback all accumulate history through conversation rather than tool calls. Automatic compaction in the Anthropic Python SDK belongs to `tool_runner` and agentic workflows with tools, so these multi-turn Claude chats summarize and replace their history in their own code, deciding both the timing and the method. That approach, described in the November 2025 Claude Cookbook, is the manual chat-loop compaction pattern. Applications on Opus 4.6 are pointed to server-side compaction.